Oluwaseun, a freelance web developer, expected a long list of remarks on a client's pull request and received just two. She suspects that smaller findings were held back and wants to know where the line is drawn.

The line is 80. Anthropic's Code Review Plugin scores each issue from 0 to 100 according to how confident it is that the issue is real, and `/code-review` reports only those scoring 80 or higher. Everything below that threshold is filtered out before the review is output. The purpose is to reduce false positives, meaning flagged problems that are not real ones.

On the plugin's scale, 50 means "Moderately confident, real but minor" and 75 means "Highly confident, real and important". Both scores fall under 80, so an issue rated at either level would not appear in Oluwaseun's review.